Uploading a plugin version in a Claude Enterprise organization stores its files together with a record of fields. For an organization that has its own key in use, encryption covers those files plus five fields of the record: `components`, `release_notes`, `manifest_version`, `description`, and `display_name`. The key doing this work is the customer-managed encryption key, and the Plugins API depends on it to return those five values and to deliver the files.